**Q: When I look back at old economic numbers, I need to keep track of when a figure came out and whether it got revised later. Does the FXMacroData plugin for Claude have anything for that?**

The `research-provenance` skill in the FXMacroData plugin is built for this. Provenance here means the record of where a figure came from, and the skill's stated purpose is to "Preserve source, revision and publication-time evidence in macroeconomic research." That covers three kinds of evidence: the origin of a figure, its revisions, and its publication time. The skill's uses include comparing releases, reviewing forecasts and studying historical availability. It is one of three skills in the plugin, next to `fxmacrodata` and `macro-evidence`.